A helpdesk technician, Noor, gets a ticket from a developer who cannot remember how Claude Code on his workstation is signed in. He might have used his Claude account or set up an API key months ago.

Noor asks him to run the Claude Code command that reports authentication status as JSON:

```bash
claude auth status
```

The answer is in the `authMethod` field of that JSON. Its value is always one of six strings: `none`, `claude.ai`, `oauth_token`, `api_key`, `api_key_helper`, or `third_party`.

Because the set is fixed, Noor can also write a small inventory script that reads `authMethod` from the output on each machine and groups the workstations by those six values.